An organization may decide that a host Claude has been reaching should now be refused, or that a refused host should be opened. The Bundle's domain entry, the rule that names the host, can be flipped with an update in the Claude Tag API (beta, limited to Claude Enterprise organizations). Plan for a fuller request than an edit such as adding `POST` to the methods, where omitted fields keep their values. Extra fields are required when the update is a switch between allow and block.